**Rubrics as checks that agents can use**

A rubric, in Claude Academy's checklist for human-agent teams, is a description of what "passing" looks like for a task. The team supplies one for every task it asks an AI agent to do. The checklist files this under "Build checks that agents can use" and says that the practice scales trust between humans and agents the most quickly.